`key-policy.json` is the file that holds the key policy when the AWS CLI is used to create an AWS KMS key for Claude customer-managed encryption keys (CMEK). The command reads it through `--policy`, and `<REGION>` is replaced with the key's region:

```bash
aws kms create-key \
  --region <REGION> \
  --description "Anthropic CMEK" \
  --key-usage ENCRYPT_DECRYPT \
  --policy file://key-policy.json
```

The output includes `KeyMetadata.Arn`, the key ARN that is needed to add the key in Claude.